Standard OIDC validation becomes possible for SPIRE-issued tokens when the trust domain's signing keys are published in OIDC form. That means a discovery document at `/.well-known/openid-configuration` together with a JWKS (JSON Web Key Set) endpoint. With those served, a JWT-SVID, SPIRE's signed workload token, can be checked the same way as other OIDC tokens, including for federation with the Claude API. The standalone helper that serves both is the SPIRE OIDC Discovery Provider.